Anthropic's Claude Cowork product guide lists three signals that a plugin, a pre-built toolkit for a role or workflow, is a good fit. First, the user keeps re-explaining the same workflow to Claude every session. Second, the task touches several tools in sequence, for example pull from CRM, draft in Docs, send via Slack. Third, the team has a "right way" of doing the thing and wants Claude to follow it consistently.